Editing the system prompt or swapping a tool definition before retrying a refused Claude API request breaks the match that fallback credit redemption (beta) requires. Serializing the same JSON differently does not, because requests are compared after parsing. Leave `connector_text`, `redacted_thinking` and `thinking` blocks from previous turns untouched; the API deals with them. Apart from limited exceptions for certain settings, the fields held fixed are `messages`, `system`, `tools`, `tool_choice`, `mcp_servers`, `container`, `context_management`, `cache_control`, `thinking` and `output_config`.